What happened after someone was paged? Anthropic's On-Call Kit answers that in each paging-log entry along one of two paths. On the first, a human acknowledges the page, as in the template's example of a page at 02:14 acked at 02:19. On the second, the deadline passes with no acknowledgement (02:29 in the example), the page is escalated once to a group, and the terminal step taken is written down. The field in `templates/paging-log.md` of anthropics/oncall-kit that holds this trace is called Ladder.